Consider a Claude Managed Agents (beta) agent whose vault credential lists `api.notion.com`, while its environment neither lists that domain nor uses `unrestricted` networking. The secret-substituted request does not succeed, because the domain must be included by both the environment and the credential, explicitly or through `unrestricted`. On the credential, the `allowed_hosts` array in `networking` governs only which requests use the secret, not which ones are allowed.